For a handover document, Ingrid has to list which of an agent's add-on abilities come from Anthropic, which her colleagues wrote, and which outside servers it connects to. Two arrays in the Claude Managed Agents agent object hold this, as returned by `POST /v1/agents` (beta, with `managed-agents-2026-04-01` in `anthropic-beta`).

The `skills` array lists resolved skills, each with a `skill_id` and a `version` that is a string. `type: "anthropic"` marks an Anthropic-managed skill, and `type: "custom"` marks a user-created one. The `mcp_servers` array lists MCP servers, each with `type: "url"`, a `name` and a `url`.

```json
"skills": [
  {"type": "anthropic", "skill_id": "<skill id>", "version": "<version>"},
  {"type": "custom", "skill_id": "<skill id>", "version": "<version>"}
],
"mcp_servers": [{"type": "url", "name": "<name>", "url": "<url>"}]
```